A hobbyist finished provisioning his M5Stack board on Windows with no errors. Later he tries to run the same flashing tool by hand from a terminal and gets "esptool not found", even though it was plainly installed.

The m5-onboard skill in the cwc-makers plugin covers this. pip's user install puts esptool in a directory that may not be on PATH, the list of places Windows searches for programs. The skill's own `detect.py` checks that directory, but other tools miss it. The skill gives three fixes for use outside the skill, and any one of them is enough:

1. Re-run the Python installer and tick "Add Python to PATH".
2. Add `%APPDATA%\Python\Python3XX\Scripts` to PATH through System Properties → Environment Variables.
3. Call the tool as a module with `python -m esptool ...`, which works regardless of PATH.